"It runs no hooks or scripts on your computer." That statement appears in the Claude plugin marketplace listing for Dazzer, a memory plugin for a user and their team's AI tools. Anyone checking whether the plugin executes hooks or scripts on their own machine has that claim from the listing. The listed contents of the Dazzer plugin are a connection to graph.dazzer.io and seven skills.